# Flashcards: where a C# SDK v13 client gets its credential

These cards cover the Anthropic C# SDK v13, which uses Claude API version `2026-10-21`. A credential here means `ApiKey`, `AuthToken` or `ClientOptions.Credentials`.

**Card 1. You set `AuthToken` in code, and `ANTHROPIC_API_KEY` is exported. What is read from outside?**
No credential environment variable and no profile on disk. The token is used.

**Card 2. What does `AnthropicCredentials.Resolve(profile: "name")` return while `ANTHROPIC_API_KEY` or `ANTHROPIC_AUTH_TOKEN` is set?**
The credentials of the profile you named.

**Card 3. Nothing is set in code. Recite the search order.**
`ANTHROPIC_API_KEY`, `ANTHROPIC_AUTH_TOKEN`, `ANTHROPIC_PROFILE`, the workload identity federation variables, the active profile on disk. The first match wins, and stderr gets one warning if the first two are both set.

**Card 4. When does that search run?**
At first use. A nonexistent `ANTHROPIC_PROFILE` throws from the first request, no longer from the constructor.

**Card 5. How do you swap credentials in `ClientOptions` you built yourself?**
Set the old one to `null`, then set the new one.

**Card 6. And through `WithOptions`?**
Pass the new credential in the modifier. It replaces the client's, whatever its kind, without `ApiKey = null`.

**Card 7. Which clients break the rule on card 6?**
The Bedrock, Bedrock Mantle, Foundry, Google Cloud and AWS clients and `AnthropicVertexClient`. They settle their authentication when built, mostly in the `Authorization` header, and their releases that depend on v13 ignore `ApiKey` or `AuthToken` from `WithOptions`. For another key on `AnthropicAwsClient`, build a new client with `ApiKey` in `AwsClientOptions`.